**`allowed-tools` with `${CLAUDE_SKILL_DIR}` in a Claude Code skill**

An `allowed-tools` Bash rule that uses `${CLAUDE_SKILL_DIR}`, paired with the same variable in the skill body, lets a Claude Code skill run a bundled script without a permission prompt. Both occurrences expand to the directory containing `SKILL.md`, so the rule matches the exact command the body tells Claude to run.

```yaml
---
name: render-chart
description: Render a chart from a CSV file
allowed-tools: Bash("${CLAUDE_SKILL_DIR}/scripts/render.sh" *)
---

Run `"${CLAUDE_SKILL_DIR}/scripts/render.sh" <csv-file>` to render the chart.
```